Monday morning, several developers update Claude Code, and Emil's server log fills with `400` responses. He hasn't touched the company relay in weeks. It passes along only a fixed list of headers and fields that he approved at setup.

The fixed list is the likely cause. New Claude Code releases add `anthropic-beta` values and request body fields. When an LLM gateway, the server that forwards Claude Code requests to a model provider, hasn't kept up, its log shows `400` responses after developers update.

Emil makes two changes. He configures the gateway to forward `anthropic-*` headers and request bodies verbatim. He also tests each new Claude Code release against the gateway before it reaches developers. To control that timing, he can pin developers to a tested version with `requiredMaximumVersion`, or with `DISABLE_UPDATES` if he distributes Claude Code through his own channel.